**Reading volume and reach from artifact analytics**

How many artifacts of one type were made on a day, how many different people made them, and how many were published are three separate numbers in the Claude API's artifact analytics. They appear as `artifacts_created_count`, `distinct_user_count` and `published_artifacts_created_count`. Each set of numbers is labeled with the MIME type in `artifact_type` and the sharing state in `is_shared`. All five fields are part of every row of the `data` array from Get Artifact Activity, `/v1/organizations/analytics/artifacts`.